# One tool round, stage by stage, under preserved thinking

This walk-through follows a log-analysis agent on Claude Haiku 5.5 through the Claude API. The model has preserved thinking, which means a `thinking` block is accepted later only if the conversation before it matches what produced it. Each stage of a tool round therefore has its own permitted actions.

**Stage 1: the call arrives.** The assistant turn contains text and a `tool_use` block. The application wants cleaned-up arguments, so it normalizes a copy in Python and runs the tool from that:

```python
import copy

args = copy.deepcopy(tool_use["input"])
args["path"] = args["path"].strip()
output = run_tool(args)  # application function
```

The stored turn keeps `tool_use.input` exactly as the API produced it, and its text blocks go back untrimmed.

**Stage 2: the result is sized.** The log is long, and this is the moment to truncate it, before any request has included it. Downscaling an image and counting a document's tokens belong here as well.

**Stage 3: the result is placed.** The tool also drew a latency plot. The plot goes inside the same tool's `tool_result`. That placement lets server-side context editing clear it later, whereas nothing on the server can prune an image from a plain user turn.

**Stage 4: the request is sent.** From now on the client does not touch that content.

**Stage 5: the history grows.** Many rounds later the old log is no longer useful. Shortening it on the client would be an edit to an earlier turn. The agent relies on server-side context editing (tool-result clearing or thinking clearing) or on server-side compaction, neither of which counts as an edit.